When two customers impose different quality clauses on the same part, keeping only the requirements they share yields parts that cannot legally ship to the stricter customer, in effect a deliberately manufactured nonconformance. Combining every requirement from both customers is also bad: each unit gets quoted with the costliest requirements, the price comes out wrong, and the plant keeps quietly losing money. These two failures, of the intersection and of the union, are the grounds on which the supplier-quote-request skill in Claude for Manufacturing forbids merging customers' clause sets.